**Newbie question: does Claude Tag need a Google service account to call Google Cloud, or can I skip that box?**

You can skip it. In the **Connect a Google Cloud identity** dialog, the field is labeled **Service account to act as (optional)**, and it decides who Claude acts as.

* Enter an email such as `claude@my-project.iam.gserviceaccount.com`, and Claude acts as that service account.
* Leave the field empty, and Claude acts as the federated identity itself, meaning the identity that your workload identity pool accepts, with IAM roles granted to it directly.

Match the field to the way you granted access in Google Cloud. The console accepts only addresses of the form `<name>@<project>.iam.gserviceaccount.com`, which rules out the default Compute Engine and App Engine service accounts.